Anyone who guesses the callback address of a concert-ticketing backend could post a fake "agent is waiting" message, or resend an old real one. The team has services in Java and C# and wants proof of who sent each request.

Claude Managed Agents webhooks (beta on the Claude API and Claude Platform on AWS, header `managed-agents-2026-04-01`) are signed. Each delivery carries three headers: `webhook-id`, `webhook-timestamp` and `webhook-signature`.

The Java service can use the SDK's `unwrap()` helper, which verifies the signature and parses the event in one step. It reports an error when the signature is invalid or the payload is more than 5 minutes old, which covers both forged requests and stale ones. The helper is named `Unwrap()` in Go and `verify()` in Rust. C# is the exception: every SDK has the helper except that one.